# Four questions about the `inline-tools-2026-09-15` beta on the Claude API

**What problem does it address?** With preserved thinking, a `thinking` block is replayed with a `signature`, and the API checks that the conversation before the block is unchanged (the prefix check). This beta gives you a way to change tools that only appends. You send the `tools` array exactly as the first request sent it, on every request, and express each later change as one appended `role: "system"` message. Earlier content never moves, so earlier thinking keeps verifying.

**What goes in the appended message?** It holds a `tool_addition` block whose `tool` has type `tool_definition`, and `definition` carries the whole entry you would otherwise place in `tools`:

```json
{"role": "system", "content": [{
  "type": "tool_addition",
  "tool": {"type": "tool_definition", "definition": {
    "name": "convert_units",
    "description": "Convert a quantity from one unit to another.",
    "input_schema": {"type": "object", "properties": {
      "value": {"type": "number"},
      "from_unit": {"type": "string"},
      "to_unit": {"type": "string"}}}}}}]}
```

The same form introduces a new tool or updates a same-name tool whose description or schema changed.

**The description I sent has a typo. Can I fix it in the stored message?** No. Once a definition message has been sent, rewording or deleting it counts as a history edit like any other, and the message has to stay as sent for the thinking to keep verifying. Append a new message with the corrected definition instead.

**Do I also need `mid-conversation-tool-changes-2026-07-01`?** No. That beta handles changes by reference, meaning changes that name a tool rather than define it, and `inline-tools-2026-09-15` covers those too. Both betas share the same placement rules, one of which forbids a tool change directly after a paused assistant turn.